A customer sends a blurry phone photo of a marked-up print, and one dimension's tolerance cannot be made out. A sales coordinator suggests filling in whatever that kind of hole usually gets so the quote can move along.

The intake form contract in the claude-for-manufacturing plugin rules that out. When a value is present but not legible, the spec's `reading_basis` (the field saying how a value reached the form) is `unreadable_flagged`. Its `nominal` and `tolerance` both stay null, and the line goes for human review.

The coordinator's shortcut has no place on the form. The contract defines no `reading_basis` value for a tolerance worked out from the feature type or from what is typical, because doing that is not permitted at all. The `customer-inquiry-intake` skill, which emits the form, leaves the two fields null for a person to review.